Marisol is about to hand control of her architecture firm's Claude accounts over to the company directory. Several freelance drafters use the Claude organization today, and she isn't sure that they appear in that directory at all.

She should check before touching the setting. On the Claude Enterprise plan, SCIM provisioning keeps membership in sync with the identity provider (IdP), and changing the provisioning mode to SCIM triggers a manual sync immediately. That sync removes any member who is not in the IdP directory and adds any member who is in it. A drafter missing from the directory would therefore be removed from the organization. Marisol first confirms that all existing members are in the IdP directory, and only then changes the mode. There is also an order to respect afterward: she has to wait for this initial resync to finish before she configures group mappings.